**We're a business outside the US running on Xero. Will the month-end close prompt us about tax prep at the end?**

It should not. Step 9 of the month-end-prep skill in Anthropic's Small Business plugin offers `/tax-prep` only to US businesses. For a Xero ledger, the organisation details decide whether the offer is made at all: the base currency, country and financial year end. Claude reads these from Xero once at the start of the close, using `get_organisation_info` and `get_organisation_financial_year`, unless the business context already carries them. An organisation whose country is not the US does not get the offer.